**Who decides whether a paused Managed Agents tool call proceeds?**

The developer's code does. Once Claude Managed Agents pauses a tool call, the allow-or-deny choice comes from the client application, which may prompt a human or follow its own rule. An unwatched run should refuse, and answering `allow` to every paused call is never acceptable. In Python this logic fits in a small function, for instance one named `approve`:

```python
def approve(event, attended: bool = True) -> bool:
    if not attended:
        return False
    return input("Allow this tool call? [y/n] ") == "y"

result = "allow" if approve(event) else "deny"
```